`AnthropicOkHttpClient`, in the package `com.anthropic.client.okhttp`, is the class through which Anthropic Java SDK clients are created. It comes with the core `anthropic-java` artifact. The object that it produces is stored in a variable of a different type, `AnthropicClient`, which belongs to `com.anthropic.client`:

```java
import com.anthropic.client.AnthropicClient;
import com.anthropic.client.okhttp.AnthropicOkHttpClient;

AnthropicClient client = AnthropicOkHttpClient.fromEnv();
```

From that point, calls to the Claude API such as `client.messages().create(params)` go through the `client` variable.